**429 and 503 in the Safety Cases API, and where a rate limit applies**

429 and 503 are Safety Cases API errors to handle by sending the request again at a later time. An extra rule covers Claude Platform on AWS and Claude Models on Google Cloud (Anthropic managed): message reads, which are requests to read a flagged message, have a rate limit on those platforms, and your traffic should stay inside it.